**My Cloud KMS key plan is ready. What order do the steps go in, and are there side effects?**

On Claude Models on Google Cloud (Anthropic managed), customer-managed encryption keys (CMEK) use Google Cloud KMS keys, and the first step isn't technical. Contact your Anthropic account representative to turn on CMEK for the organization that setup created. Then open the Claude Console and create, add, verify, and attach the key.

One side effect concerns Anthropic's Business Associate Agreement (BAA), which is accepted when enabling HIPAA readiness. Once any workspace has a customer-managed key, Anthropic might not email the record of acceptance. In that case, download the BAA from the **HIPAA compliance** card in the Claude Console after accepting.